**What are the Compliance API content endpoints actually for?**

*I'm new on the team and see routes for chats, files and projects. Who calls these, and do Cowork sessions show up there?*

They give compliance reviewers in a Claude Enterprise organization access to claude.ai content: chats, file uploads, projects and project attachments. Three uses are supported. One is eDiscovery exports, short for electronic discovery. Another is enforcement of data loss prevention, usually written DLP. The third is responding to account deletions.

Cowork session transcripts are not part of this set. Transcripts of sessions in apps such as Cowork and Claude Code come from the Compliance API's separate session transcript retrieval, so look there for that material.